The webhook signing key, stored in `ANTHROPIC_WEBHOOK_SIGNING_KEY`, is picked up from the environment by the Anthropic Python SDK client. In a Claude Managed Agents self-hosted worker, that client is built with the environment key as its `auth_token`. Since the client reads the signing key itself, the call to `client.beta.webhooks.unwrap()` does not include it.

```python
import os
import anthropic

environment_key = os.environ["ANTHROPIC_ENVIRONMENT_KEY"]
client = anthropic.AsyncAnthropic(auth_token=environment_key)

# raw: request body bytes; headers: request headers
event = client.beta.webhooks.unwrap(raw.decode(), headers=headers)
```